**Pre-launch checklist: an IDE integration that gives Claude several tools**

This checklist is for a developer who is building Claude's text editor tool into an IDE or another development tool and plans to send it along with additional Claude tools, such as the Bash tool for running shell commands. The text editor tool lets Claude view, create and edit text files in a code base.

1. **Settle the scope.** An IDE integration can host several workflows that suit the tool: code review in which Claude examines and improves code, a debugging assistant, conversion of files from one format to another, and automatic documentation of code. Decide which ones ship first.

2. **Confirm the platform.** The tool works through the Messages API on every model. It is offered on the Claude API, Microsoft Foundry, Claude Platform on AWS, Amazon Bedrock, Amazon Bedrock (bedrock-runtime), and Claude Models on Google Cloud in both the Anthropic managed and the Google managed form.

3. **Pair versions with the model.** Combining tools in one request is supported. Check that each tool's version matches the model that the integration calls, and repeat the check when the model changes.

4. **Total the token overhead.** Count the additional tokens for all tools in the request, not only for the text editor.

5. **Write the handler.** Because this is a client-side tool, its commands execute in your environment. Your code performs the file operations, so it should back up files before edits, make sure that `str_replace` has exactly one match, and verify changes afterward.

6. **Record the retention status accurately.** On `/v1/messages`, the `text_editor` tool is eligible for zero data retention. Restrictions apply to Covered Models, and that condition belongs next to the eligibility wherever you write it down.